Elena works in a monorepo for a hotel booking company, where the guest chatbot sits beside services owned by other teams. She wants the chatbot on a newer Claude model, and she fears an automated tool will rewrite her colleagues' code if her request is vague.

The `migrate` subcommand of the `claude-api` skill in Claude Code guards against this. When the scope is unclear, for instance when she names only the target model, the skill asks before it edits anything. She picks one of three answers: the entire working directory, a subdirectory, or a list of files. The question is identical for Messages API code and for Claude Managed Agents (beta) code.

She can also state the scope up front:

```text
/claude-api migrate everything under src/ to the latest Claude Opus model
```